The Subject Alternative Name (SAN) on an MCP tunnel proxy's server certificate must match `*.<tunnel-domain>`, a wildcard over the domain assigned to the tunnel. This requirement applies to inner TLS, the TLS connection from Anthropic to your proxy in MCP tunnels on Claude Platform (research preview). Inspect the SAN whenever the proxy logs `tls handshake failed`, since that message means Anthropic rejected the certificate.